**Could someone paste a full command for pulling a workspace's rate limits on Google Cloud (Anthropic managed)? I keep mixing it up with the AWS one.**

Here is the request for List Workspace Rate Limits, a beta endpoint of the Claude API:

```bash
curl https://claude.googleapis.com/v1/projects/$ANTHROPIC_GOOGLE_CLOUD_PROJECT/locations/global/claudeOrganization/invoke/v1/organizations/workspaces/$WORKSPACE_ID/rate_limits \
    -H 'anthropic-version: 2026-10-21' \
    -H "Authorization: Bearer $(gcloud auth application-default print-access-token)"
```

Set `ANTHROPIC_GOOGLE_CLOUD_PROJECT` to your Google Cloud project and `WORKSPACE_ID` to the workspace's ID. The command has just two headers: the API version and a bearer token from gcloud application default credentials. The SigV4 options, `x-amz-security-token` and `anthropic-workspace-id` that you may remember belong to the Claude Platform on AWS example and do not appear here.